Some tag keys in Claude Enterprise's beta project tags feature restrict projects to codes on a list that the key keeps. Others accept whatever valid code you send, unless it has been archived. In claude.ai these two modes read **Predefined values only** and **Any value**. In the Admin API, the tag key object reports the mode in `allow_any_value`, which is `false` for the restricted mode and `true` for the open one.